**Filling in a feature matrix: ZDR and HIPAA columns**

*I'm documenting Claude Platform features for our wiki. What goes in the zero data retention and HIPAA cells for the code execution tool?*

Write "Not eligible" in both cells. The status applies to `/v1/messages` requests that include the `code_execution` tool.

For zero data retention (ZDR), add the detail that explains it: code execution runs in server-side sandbox containers, and container data is retained for up to 30 days. That data covers execution artifacts, uploaded files, outputs and everything else processed within the container environment. The HIPAA cell is a separate status, and it is also not eligible. A useful footnote for your matrix is that files code execution creates in the Files API persist until you delete them.